An accounting app wants Claude to pull invoice totals from the app's own database. The developer describes the operation in a schema, keeps the query code in the application and hands back the totals after each call. Claude works from that schema and those totals without ever receiving the query code. The same approach covers making an HTTP call or writing a file. On the Claude API this is a user-defined tool, the most common kind and the one behind the vast majority of tool-use traffic.